"Why is it still talking about the closed pool?" asks the developer of a hotel concierge chatbot built on the Claude Messages API. Five turns earlier, the app appended this message after a guest's question, expecting it to matter once:

```json
{ "role": "system", "content": "The pool is closed for cleaning. Suggest the spa instead." }
```

A mid-conversation system message with no `clear_at` field behaves as `clear_at: "never"`, the default. The model receives its text at its position in `messages` on every request that includes it, so the pool note is delivered again on each turn. That default suits instructions meant to last for the rest of the conversation.

Future notes that should apply to one turn only can set `clear_at` to `"next_user_message"`, which stops delivering the text once a later user message exists. That option is in beta and needs the `mid-conversation-system-clear-at-2026-08-21` beta header.